**Test plan: a Security posture collector for a parent organization**

The collector under test reports on every organization beneath one parent organization. It calls the Compliance API's Security posture results endpoint and reads the Activity Feed. Security posture is the claude.ai page that rates Claude settings against Anthropic's recommended controls, and an attestation is a person's recorded statement about one control.

**T1. One call per organization.** Given four organizations, the collector makes four calls, because each call reads a single organization.

**T2. Fields.** For every control listed, the collector stores `id`, `display_name`, and `rating`, and accepts `passed`, `failed`, `not_attested`, and `descriptive`.

**T3. Timestamps.** The response describes the time of the request and carries no history, so the collector labels stored results with the time it called.

**T4. Claude Console organization.** The endpoint returns 404 and the feed contains no Security posture activities. The run continues to the next organization.

**T5. Plan other than Claude Enterprise.** The expected outcome matches T4.

**T6. Page turned off.** The endpoint returns 404, and the collector does not retry with the parent organization's key, which would also get 404 until the page is turned on.

**T7. Unexplained 404.** The organization is on Claude Enterprise, Security posture is available to it, the parent has the Compliance API enabled, and the page is on, yet the call returns 404. This happens for some organizations, and the collector reports "no results available."

**T8. Gaps.** A control or attestation seen on the page or in the feed is missing from the response. The collector raises no corruption error, because the response leaves out some controls and some attestations.